**The one-profile limit of `ANTHROPIC_DEFAULT_*_MODEL` on Amazon Bedrock**

The `ANTHROPIC_DEFAULT_*_MODEL` environment variables in Claude Code, such as `ANTHROPIC_DEFAULT_OPUS_MODEL`, each configure a single Amazon Bedrock inference profile for one model family:

```bash
export ANTHROPIC_DEFAULT_OPUS_MODEL='us.anthropic.claude-opus-4-8'
export ANTHROPIC_DEFAULT_SONNET_MODEL='us.anthropic.claude-sonnet-4-6'
```

They can't route several versions of one family to different profiles. An organization that wants multiple versions in the `/model` picker, each sent to its own application inference profile ARN, uses the `modelOverrides` setting in its settings file instead.